**Q: How does Anthropic's clinical-trial-protocol skill find comparable devices for a Class II product?**

A: It uses the 510(k) Research Track, which is Step 2A.3b in `references/01-research-protocols.md` of the clinical-trial-protocol skill in the anthropics/healthcare GitHub repository. The track covers Class I and Class II devices that have predicates, meaning earlier cleared devices listed in the FDA 510(k) Database. Claude is told to query that database for the device type and to extract data from 3-5 recent predicates. Two preferences shape the selection: devices from the last 5-10 years, and devices with a similar indication. A Class I device reaches this track only if it is not exempt, and a Class II device with no predicates leads Claude to consider the De Novo track instead.